`/vendor-ai-review`, from the ai-governance-legal plugin in anthropics/claude-for-legal, has Claude check vendor AI terms against company AI policy, and two of its common conflicts concern vendor status and disclosure. One arises when the company's approved vendor list does not include the vendor, or when its blocklist does. The other arises when the policy requires disclosure to affected parties but the vendor's terms impose a confidentiality obligation on AI system capabilities that would prevent that disclosure.